A legal team that has not yet written a template for some inquiry type can still get a starting point. In that case Claude's instructions are to report that no templates were found for the type, offer help in creating one and supply a reasonable default response structure. Teams that do keep templates in local settings, for example in `legal.local.md` or a templates directory, have the appropriate one loaded and its required variables (recipient name, dates, specific details) identified. Both paths belong to the "Load Template" step of the legal-response skill, run as `/legal-response` in Anthropic's Legal Productivity Plugin.